**Repository limits and authorship when messaging Claude privately**

If Claude cannot work with a certain repository in a private Slack conversation, check whether that repository is connected on your own account. A one-to-one DM session with `@Claude`, once you have connected a Claude account, is limited to the repositories connected there. Authorship does not switch to you, though: in Claude Tag, a pull request started from a DM still lists the Claude GitHub App as its author, matching what happens in channels.